**Q: I write a lot of spreadsheet automation in Python. What library does the Claude Agent SDK Excel Demo rely on, and do its samples deal with appearance at all?**

The Python library used by Anthropic's Excel Demo is openpyxl, documented at openpyxl.readthedocs.io. Appearance is covered: the Python examples in the demo's `agent/` folder include custom spreadsheet generation with styling, borders and conditional formatting. These sit alongside the two named examples, the Workout Tracker (a multi-sheet fitness log with automatic summary statistics) and the Budget Tracker (financial tracking with formulas and data validation).

Running the Python examples requires Python 3.9+. The Excel Demo as a whole is for local development only and should not be used in production or at scale.